A developer of a code-migration product has rescued several `/workspace` archives from self-hosted Claude Managed Agents sessions during a database restore. They contain repositories that agents were editing, and the tempting next move is to extract one into the projects folder and open it in an editor.

Two precautions come first. The developer checks that `tar -tf` lists the expected files in each archive. In a restore, that check belongs before the sandboxes start, because starting them permanently deletes the `/workspace` files of sessions created since the backup.

The contents also count as untrusted, because an agent wrote them. They get unpacked in an empty directory, which rules out the projects folder. `git` must not run in that directory, and the rule covers indirect use: an editor or a shell prompt that calls `git` is off limits there as well.